An hour before sending a sector overview to a client, a boutique adviser worries about small slips: an unlabeled column, a stale date, a broken cell. The comps-analysis skill in Anthropic's financial-services repository gives Claude an output checklist to verify before a comparable company analysis (a "comp analysis") is delivered. Four of its items match her worries:

- Units are clearly labeled (millions/billions).
- The date stamp is current, in the form "As of [Date]".
- Sanity checks pass, meaning margins are logical and multiples are reasonable.
- Formula auditing shows no errors: no `#DIV/0!`, `#REF!` or `#N/A`.

The skill's example template shows the first two in a single header line: "As of Q4 2024 | All figures in USD Millions". For the sanity checks, its red flags include margins that don't make sense for the industry and P/E ratios above 100x without a hypergrowth story.